**Outdated SDK versions and finished simulive webinars in Zoom**

A simulive webinar that is already over cannot be joined, and the Zoom Meeting SDK for Web signals this as UNABLE_JOIN_ENDED_SIMULIVE, code 13208. An app running an SDK release that has lost support faces a problem it can repair by moving to the latest version. According to the error-code reference of the Zoom plugin in Anthropic's knowledge-work-plugins repository, that second case is reported as SDK_VERSION_UNSUPPORTED, code 10000.